**Q: I've got a fairly specialized use case and would love a dedicated MCP feature for it. What are the odds it gets added to the core protocol?**

First check whether it can be built from what already exists. The Model Context Protocol (MCP) provides three foundational primitives: resources, tools and prompts. Under the design principle "composability over specificity," MCP doesn't add protocol features for use cases that can be constructed from those building blocks. The aim is to keep the protocol's surface area small and implementations simple.

If your use case can be assembled from resources, tools and prompts, this principle counts against a dedicated feature. Patterns that emerge from combining the primitives are captured by extensions, with MCP Apps and Tasks as two examples.